# Decision guide: `mcp_servers` or the TypeScript SDK's MCP helpers

A TypeScript developer has two ways to use Model Context Protocol (MCP) servers with Claude. One is the Claude API's `mcp_servers` parameter, through which Claude connects directly to remote MCP servers. The other is a set of helpers in the Anthropic TypeScript SDK, found at the beta path `@anthropic-ai/sdk/helpers/beta/mcp`: `mcpTools`, `mcpMessages`, `mcpResourceToContent` and `mcpResourceToFile`. They translate MCP types into Claude API types, which cuts boilerplate.

| Situation | Choice |
|---|---|
| The server is remote, reachable by URL, and only its tools are needed | `mcp_servers` |
| The server runs locally | MCP helpers |
| The application needs MCP prompts | MCP helpers |
| The application needs MCP resources | MCP helpers |
| The application needs more control over the MCP connection | MCP helpers |

Both conditions in the first row matter. A remote server whose prompts or resources you want points to the helpers, and so does a local server that offers only tools.

With the helpers, your code opens the connection. This example connects to a local server over stdio and lets Claude run its tools:

```typescript
import Anthropic from "@anthropic-ai/sdk";
import { mcpTools } from "@anthropic-ai/sdk/helpers/beta/mcp";
import { Client } from "@modelcontextprotocol/sdk/client/index.js";
import { StdioClientTransport } from "@modelcontextprotocol/sdk/client/stdio.js";

const anthropic = new Anthropic();
const mcpClient = new Client({ name: "my-client", version: "1.0.0" });
await mcpClient.connect(new StdioClientTransport({ command: "mcp-server", args: [] }));

const { tools } = await mcpClient.listTools();
const finalMessage = await anthropic.beta.messages.toolRunner({
  model: "claude-opus-5-6",
  max_tokens: 1024,
  messages: [{ role: "user", content: "Use the available tools" }],
  tools: mcpTools(tools, mcpClient)
});
console.log(finalMessage.content);
```

`mcpTools` takes two arguments, the list from `listTools()` and the connected client, and its output goes in the `tools` field of the beta `toolRunner()` call.